**Schema proposal: a table for preserved-thinking request records**

Claude API models with preserved thinking (Claude Fable 5.2 and 5.1, Claude Mythos 5.2 and 5.1, Opus 5.5+, Sonnet 5.5+, Claude Haiku 5.5) drop or reject a replayed `thinking` block when the history before it has changed. This table stores one row per request. It mirrors what the replay script `drop_block_probe.py` records, and production traffic should keep the same data. The column names are ours.

```sql
CREATE TABLE thinking_request_log (
  conversation_id        TEXT,
  turn_index             INTEGER,
  replayed_block_count   INTEGER,
  input_transformations  TEXT,     -- every entry, as JSON
  mismatch_header        TEXT,     -- NULL when absent
  http_status            INTEGER,
  error_text             TEXT,     -- filled on a 400
  request_id             TEXT,
  system_hash            TEXT,
  tools_hash             TEXT,
  messages_hashes        TEXT      -- one per replayed block
);
```

`input_transformations` is the response array that reports dropped blocks. `mismatch_header` holds `anthropic-thinking-prefix-mismatch`, an unpublished header that may change or disappear and can be missed on streamed responses; NULL means no diagnosis, not an intact conversation.

The three hash columns remove any reliance on that header. The client computes them from the parts a block is bound to: `system` in canonical form, `tools` keyed by name, and `messages` up to each replayed thinking block. Ordering a conversation's rows by turn and looking for the first hash that differs for the same part locates the request where the history changed.

The table stops there. Neither the array, the header nor the 400 text identifies the application code responsible. An investigation uses the header's `pattern` and `changed_validated`, when logged, to choose where in the request to look, diffs the two neighbouring requests to see the change, and scans the code for whatever wrote it.